A mining group's reporting script refers to its subsidiaries by internal cost-center codes such as `AU-WEST-07`. The developer drops one into the request for that subsidiary's Claude add-ons and gets a `400` back.

The Plugins API for Claude Enterprise organizations selects the organization to read through the `organization_id` query parameter on `GET` endpoints, and it takes two formats only. One is the organization UUID shown in claude.ai's settings. The other is that ID's `org_`-prefixed form. A value that is neither a UUID nor an `org_` ID returns `400`.

The fix is a small mapping from each cost-center code to the UUID copied from claude.ai's settings. A valid format alone is not enough: reading another linked organization also takes a `read:org_audit` or `read:compliance_org_data` key created for all linked organizations.